Avoiding both gaps and duplicates when a Python client rejoins a Claude Managed Agents session (beta) takes a set of known IDs, built while the new stream is open and buffering.

```python
with client.beta.sessions.events.stream(session.id) as stream:
    history = client.beta.sessions.events.list(session.id)
    seen_event_ids = {past_event.id for past_event in history}

    for event in stream:
        if event.type in ("event_start", "event_delta"):
            continue
        if event.id in seen_event_ids:
            continue
        seen_event_ids.add(event.id)
        print(event.type)
```

The type test for `event_start` and `event_delta` comes ahead of the `event.id` lookup. Past events come from `client.beta.sessions.events.list`, and `seen_event_ids` grows with each unseen live event.